**Q: My teammate logged an ID starting with `vlt_` from our Claude Managed Agents service. What kind of object is that, and which Java call produces one?**

That prefix marks a vault, the Managed Agents object that holds credentials for MCP servers. You get one from `vaults().create`, in the beta namespace of the Anthropic Java SDK, by passing a `VaultCreateParams` with a display name:

```java
import com.anthropic.models.beta.vaults.VaultCreateParams;

var vault = client.beta().vaults().create(VaultCreateParams.builder()
    .displayName("Alice")
    .build());
System.out.println(vault.id()); // "vlt_01ABC..."
```

The call returns the vault, and `id()` gives a value such as `vlt_01ABC...`. That ID is what you pass later when you add a credential to the vault or attach the vault to a session.